**Suppose Claude's first plan is wrong in an Agent Skill that uses plan-validate-execute. Haven't my source documents already been damaged by then?**

No. In the plan-validate-execute pattern, Claude writes a structured plan file (for example `changes.json`), a script validates it, and execution comes last. Planning is reversible: Claude can iterate on the plan file without touching the originals, so a bad first draft only needs to be revised and checked again.

The check is also machine-verifiable. A script provides objective verification of the plan, and it does so before any change is applied. When validation fails, the error messages point to specific problems. The reversibility applies to the planning stage, and the workflow still ends with a verify step after execution.